A crossword publisher runs two containerized agent runners: a TypeScript one for clue editing and a Python one for grid checking. A teammate suggests leaving Docker's stop settings alone for both.

The default is too short for self-hosted workers in Claude Managed Agents (beta), the processes that run sessions on your own hosts. Docker sends SIGKILL 10 seconds after the stop signal, while a stopping worker needs time to end an in-flight tool call and upload changed files to a memory store. A kill before teardown loses unsynced memory edits. Raise the limit on `docker run`, using 60 seconds, or 210 seconds for a Python worker:

```bash
# TypeScript worker
docker run --stop-timeout 60 clue-editor-image
# Python worker
docker run --stop-timeout 210 grid-checker-image
```

If the publisher later moves to an orchestrator, its termination grace period gets the same number of seconds instead.